# The retired Claude Sonnet models and their successors

Anthropic ends a model's life in two steps. Deprecation assigns a retirement date and a recommended replacement while the model keeps working. Retirement removes the model, and requests to it fail. The Sonnet family went through this cycle five times between January 2025 and November 2026.

Claude Sonnet 3 (`claude-3-sonnet-20240229`) came first. It was deprecated on January 21, 2025 and retired on July 21, 2025, alongside `claude-2.0` and `claude-2.1`, whose recommended replacement is `claude-opus-4-8`. Both Claude Sonnet 3.5 models, `claude-3-5-sonnet-20240620` and `claude-3-5-sonnet-20241022`, followed: they were deprecated on August 13, 2025 and retired on October 28, 2025. Claude Sonnet 3.7 (`claude-3-7-sonnet-20250219`) was deprecated on October 28, 2025 and left the Claude API on February 19, 2026. Claude Sonnet 4 (`claude-sonnet-4-20250514`) shared its dates with Claude Opus 4 (`claude-opus-4-20250514`, replaced by `claude-opus-4-8`): deprecation on April 14, 2026, and Claude API retirement on June 15, 2026.

For all of those Sonnet models, from Claude Sonnet 3 through Claude Sonnet 4, the recommended replacement is `claude-sonnet-5-5`.

Claude Sonnet 4.5 breaks that pattern, because its recommended replacement is `claude-sonnet-5-6`. Anthropic deprecated `claude-sonnet-4-5-20250929` on September 30, 2026 and retired it on Anthropic-operated platforms on November 30, 2026, together with the dateless ID `claude-sonnet-4-5`. The retirement did not reach every platform. On Amazon Bedrock (`bedrock-runtime`), which is partner-operated and sets its own schedule, Claude Sonnet 4.5 stayed available as a deprecated model.